**Normalizing labels before scoring**

Label strings are cleaned up before they are compared in the Claude Cookbook guide "Classification with Claude" (May 19, 2024). Its Python `evaluate` function applies `.strip()` to every expected label (`y_true`) and to every predicted label (`y_pred`), not to one side alone. Only then does it calculate metrics over `labels`, the list of insurance ticket categories. The printed table of precision, recall, f1-score and support comes from scikit-learn's `classification_report`, and the grid of true against predicted categories comes from `confusion_matrix`.

```python
y_true = [label.strip() for label in y_true]
y_pred = [label.strip() for label in y_pred]
report = classification_report(y_true, y_pred, labels=labels, zero_division=1)
cm = confusion_matrix(y_true, y_pred, labels=labels)
print(report)
```